**Why does `max_tokens: 0` return a 400 on my Claude Opus 4.5 request with `budget_tokens` set?**

Extended thinking doesn't allow it. When a Claude API request uses thinking type `"enabled"` with a `budget_tokens` value, setting `max_tokens` to 0 produces a 400 error. The practical consequence concerns prompt caching: cache pre-warming, which loads the cache ahead of real traffic with a `max_tokens: 0` request, isn't possible with extended thinking. This restriction belongs to the feature, so it applies on Claude Opus 4.5 and the other models that use a fixed thinking budget. Send a nonzero `max_tokens`, and without interleaving keep it above `budget_tokens`, whose minimum is 1,024.